A new paralegal on a Windows laptop tells the help desk that Claude Desktop shows her two Box options, `Box-Windows` and `Box-macOS`. Her firm runs Claude Desktop on third-party inference and keeps one Box entry for each operating system.

The thing to check is her group membership. With two entries, admins use per-group permission policies: the policy for the Windows users' group selects `Box-Windows`, and the policy for the Mac users' group selects `Box-macOS`. A user who belongs to neither group, or to both, gets both entries. Placing the paralegal in the Windows group alone addresses either case.

When writing these policies, the admin must also have each one select the other MCP servers that its group needs, in addition to the Box entry.